An astronomy club's observing-plan bot changes its consulting model halfway through a chat that includes Claude's thinking blocks. The developer added a fix for the resulting 400 error, but only to the single request where the change happened.

The fix has to stay on. The bot uses the advisor tool (beta header `advisor-tool-2026-03-01`), where an executor model consults an advisor model. Editing or removing that tool is an edit to `tools`, which invalidates earlier thinking blocks and can cause a 400 if the executor model runs the prefix check. Setting `thinking.block_binding.prefix_mismatch_behavior` to `"drop_block"` makes the API drop those blocks so the chat can continue. It belongs on the request with the edit and on every later request in the conversation. The setting is in beta and needs its own header, so the Python SDK call lists both:

```python
betas=["advisor-tool-2026-03-01", "thinking-binding-controls-2026-08-01"]
```